You can predict whether guidance will be readable from the advisor model ID alone. In the beta advisor tool (Claude Messages API, type `advisor_20260301`), where an executor model consults a second model, encryption is the rule: `claude-opus-5-6` and every other advisor not on a short list produce `advisor_redacted_result`. The list covers Claude Opus 4.8, 4.7 and 4.6 plus Claude Sonnet 5 and Claude Sonnet 4.6, whose advice is returned as plaintext under the type `advisor_result`.